A contract-review vendor deploys the same product on whichever cloud each customer uses. Its developer asks whether the code that reads why Claude declined a request must be switched off on some hosts or models.

Refusal categories, the values that label a declined request, are stable on the Claude API, Amazon Bedrock, Amazon Bedrock (bedrock-runtime), Claude Platform on AWS, Claude Models on Google Cloud (Anthropic managed and Google managed), and Microsoft Foundry. The supported models are:

- `claude-fable-5-2`, `claude-fable-5-1`, `claude-fable-5`
- `claude-mythos-5-2`, `claude-mythos-5-1`, `claude-mythos-5`
- `claude-opus-5-6`, `claude-opus-5-5`, `claude-opus-5`
- `claude-sonnet-5-6`, `claude-sonnet-5-5`
- `claude-haiku-5-5`

On those platforms and models, the category-reading code can stay on. Each model has its own safeguards, so the handler should cover every value regardless of which model a customer runs.